"Why did it just say hello instead of looking anything up?" asks a developer testing a garden-center chatbot on Claude Opus 5.6. Her Claude Messages API request lists a plant-stock function under `tools` and says nothing else about when to use it.

The answer is a default. The `tool_choice` parameter controls whether Claude calls a tool, and leaving it out of a request that provides tools is the same as sending this:

```json
{"type": "auto"}
```

Under `auto`, Claude determines for itself whether to call one of the tools or to respond without a call, so a plain reply to a greeting is a permitted outcome. The default is different when a request provides no tools at all: `tool_choice` is then `none`, under which Claude can't call tools. For the chatbot, the code needs to handle both a text-only answer and a response containing a `tool_use` block.